**Worked example: three sessions arrive at the openshell-policy hook**

Suppose an operator runs Anthropic's openshell-policy quickstart (claude-quickstarts repository), which serves Claude Managed Agents sessions in NVIDIA OpenShell sandboxes. Each kind of agent has a profile, and each profile has a signed ceiling, the most network access its sessions may hold. Work items pass through `dispatcher/hook.sh`, whose steps are `admit`, `policy`, `verify` and `start`.

**Session A is new and matches its profile.** In `admit`, the hook looks up the profile in the operator's map, reads the agent using the session's token and compares it with the profile. `policy` provides a starting policy proved inside the ceiling. `verify` proves the new sandbox's live policy, and `start` checks for a stop one final time. When A returns later, `verify` proves the live policy of its existing sandbox as well.

**Session B coordinates other agents.** Its sub-agents would share B's sandbox, token and policy. The quickstart refuses B as it refuses a session with web tools that its profile does not accept. If those agents deserve different levels of trust, the README recommends giving them separate sessions and separate profiles.

**Session C has been stopped.** `admit` refuses it.

What each profile admits is set in `agentpolicy.yaml`, next to the review mode, the breaker (which stops a session after rejected proposals) and the API address that sandboxes reach. The supporting code is under `src/agentpolicy/`: the environment map, the prover and gateway clients, the audit collector, the Claude reviewer, and the prepare, grow, promote, shrink and stop operations.